The "Fast Decision Tree" in the Video SDK macOS runbook of the partner-built Zoom plugin for Claude maps symptoms to likely causes. Its first branch reads: "Join fails immediately -> invalid/expired token or session field mismatch." The token in question is the session JWT generated by the app's backend, and the session fields are `sessionName`, `userName` and role type, which the runbook says to resolve before joining.